A general counsel is two weeks from completing an acquisition, and the head of corporate development keeps asking what still stands in the way. She also knows a pile of contract transfers awaits afterward.

For the first question, the corporate-legal plugin in Anthropic's claude-for-legal repository offers `/corporate-legal:closing-checklist`. It shows what is left to close (conditions, documents, consents, filings) along with the critical path. The plugin's cold-start-interview skill suggests it as the first command for anyone with an active deal, because it shows immediately where the plugin fits in the workflow.

Once the deal has closed, `/corporate-legal:integration-management` covers the next stage. It provides a phased workplan, consent tracking and contract assignment at scale for a just-closed deal.

She would run them in this order:

```
/corporate-legal:closing-checklist
/corporate-legal:integration-management
```